IDs, paths, URLs, names and keys; numbers, dates, configurations and redacted credentials; background, constraints and preferences; and citations of whatever was referenced during the chat: these are the details Claude is asked to carry forward when a long conversation is compressed with the Claude Cookbook's session memory prompt. Credentials are redacted in the summary. The Python recipe "Session memory compaction" gathers all four groups (identifiers, values, context, citations) under the summary heading Key References.